The operations lead at a regional bakery chain asks Claude, with Anthropic's internal-comms skill in use, to "write something about the new delivery schedule." He has said nothing about who will read it or how it should sound. What is Claude instructed to do first?

The `general-comms.md` guide, part of the internal-comms skill in the anthropics/skills GitHub repository, covers company messages that are not 3P updates, newsletters, or FAQs. It lists four steps for Claude to take before writing:

1. Ask the user about the target audience.
2. Understand the communication's purpose.
3. Clarify the desired tone: formal, casual, urgent, or informational.
4. Confirm any specific formatting requirements.

For the bakery, that means settling whether drivers or store managers are the readers, what the notice should accomplish, which tone fits, and what format is required. Under the guide, drafting comes after those four points.